After an update that asked for additional permissions, a support lead at a software company starts receiving tickets: employees who used the company's Zoom app last week now find that it fails. He needs a short list of things to verify.

The enterprise app deployment guide in the Zoom plugin for Claude, part of Anthropic's `knowledge-work-plugins` GitHub repository, names common fix patterns for company-wide deployment problems. One is to ensure that the app is configured for the right audience and install flow. Another is to ensure that the required scopes, meaning the permissions the app requests, are approved, and that users have re-consented if the scopes changed.

Because this update changed the scopes, the second pattern applies directly. The support lead confirms that the new scopes are approved and that affected users have consented again, then checks the audience and install flow settings as well.